# Timeline of one research turn in the Chat SDK × Claude Managed Agents quickstart

The `managed-agents/chat-sdk` quickstart in anthropics/claude-quickstarts offers a research analyst in a browser chat window. Following a single turn shows which component acts at each point and why the turn's length matters for hosting.

1. **The user asks for a brief.** The message is typed into a chat surface owned by Vercel's Chat SDK. The conversation is tied to one persistent Claude Managed Agents session.
2. **The request is held.** The `/api/chat` route stays open for the whole turn. It is one of the `/api` routes, which together are a single platform-neutral Hono app in `src/app.ts`.
3. **The agent researches.** Managed Agents runs the tool loop and the sandboxed web research server-side. Session state lives there as well, along with optional memory stores.
4. **Activity becomes visible.** A live feed in the browser shows the tool calls that the analyst makes.
5. **The reply arrives.** It streams token by token where token previews (`event_deltas`) are available. The README notes that they are gated per organization during the rollout of the 2026-07-01 Managed Agents update, and that replies otherwise arrive whole.
6. **The turn is kept.** Its tool calls stay in the transcript as a collapsible trace.

Step 2 sets the hosting requirement. A single long-lived process, started with `npm start` and `HOST=0.0.0.0` once the demo `getUser` has been replaced, holds streams as long as a turn needs. The app also runs anywhere that can host a Hono app, by mounting `deployedApi()` and serving the page statically. On such hosts the limit to watch is duration rather than runtime, as serverless caps are often seconds.